A developer adapting Anthropic's pitch-agent plugin for a banking team wonders whether Claude could skip the supporting documents and open them only when a slide goes wrong. The pitch-deck skill in the anthropics/financial-services repository says otherwise: Claude should read all four reference files at the start of the task, before beginning any work, because they contain critical patterns and anti-patterns that affect the approach. The instruction adds, "Do not wait until you encounter issues."

The four files sit in the skill's `reference/` folder:

- `formatting-standards.md` covers text, bullets, tables, charts and alignment.
- `slide-templates.md` gives content mapping guidance for common slide types.
- `xml-reference.md` holds PowerPoint XML patterns for tables, shapes and arrows.
- `calculation-standards.md` lists financial formulas for verification, such as CAGR and consensus.